"Invalid frontmatter" is a skill upload error that Anthropic's "The Complete Guide to Building Skills for Claude" attributes to a YAML formatting issue. The frontmatter is the YAML block between `---` delimiters that holds a skill's name and description. The guide shows missing delimiters and unclosed quotes as common mistakes, alongside the correct form:

```yaml
# Wrong - missing delimiters
name: my-skill
description: Does things

# Wrong - unclosed quotes
name: my-skill
description: "Does things

# Correct
---
name: my-skill
description: Does things
---
```